A contractor named Aisha has inherited a script that retires old agent jobs, but the lines setting the version and feature headers were left as blanks. She needs exact values to fill in and also wants to know how stable the call is before she hands the work back.

The call is Archive Deployment, `POST /v1/deployments/{deployment_id}/archive`, which archives a Claude Managed Agents deployment (a configured instance of an agent). It belongs to the beta Claude API, which is worth noting in her handover. The example requests carry these two headers:

```
anthropic-beta: managed-agents-2026-04-01
anthropic-version: 2026-10-21
```

The same pair appears in all three examples: the direct Claude API at `api.anthropic.com`, Claude Platform on AWS, and Google Cloud (Anthropic managed). Both headers are listed as optional for the endpoint, and Aisha can match the examples by sending both values as written.